When a user says "audit prep", "regulatory requirement" or simply "compliance", or names the frameworks "SOC 2", "ISO 27001" or "GDPR", those words match the triggers of one skill in Anthropic's Operations plugin. A request for help documenting, tracking or preparing for compliance activities also fits, according to the skill's description. The skill is `compliance-tracking`, found in the anthropics/knowledge-work-plugins repository on GitHub.